`user_profile_id` is a read-only String on each Workspace returned by the `anthropic_workspaces` data source in the Anthropic Terraform provider. It gives the ID of the user profile attached to the Workspace, and it is null if the Workspace has none. The attachment has a consequence for requests: every inference request through a Workspace that has a user profile must name that profile.